**Q: I'm naming my first Claude Code plugin and the marketplace it ships in. Which characters can I use?**

The rule comes from the plugin id, which joins the two names with `@`, as in `my-plugin@my-marketplace`. Each part of that id may use only:

- the letters a-z and A-Z
- digits
- `.`, `_` and `-`

Each part must also start with a letter or a digit. An underscore is fine later in a name, but `_internal` is invalid because it begins with `_`, while `internal-tools` fits the rule.

The part after `@` is the marketplace name, and it comes from the `name` field in the marketplace's `marketplace.json`. That field is what you edit to set or change it.